**`BetaMCPToolConfig` and `BetaMCPToolDefaultConfig` (Claude Platform, beta Messages API)**

`BetaMCPToolConfig` is the beta Messages API object that configures one specific tool in an MCP toolset. `BetaMCPToolDefaultConfig` is its counterpart for the toolset's defaults: it holds the default configuration for tools in that toolset. The two objects have the same pair of fields, `defer_loading` and `enabled`, and each of these is an optional boolean.

```
BetaMCPToolConfig object
  defer_loading: optional boolean
  enabled: optional boolean

BetaMCPToolDefaultConfig object
  defer_loading: optional boolean
  enabled: optional boolean
```